# Code review: agent picker for a Claude Managed Agents integration

A partner building on Claude Managed Agents (beta) submitted this JavaScript configuration for its own user interface. It is application code and makes no API calls.

```javascript
const picker = {
  menuLabel: "Assistant",
  options: ["Claude Code Agent", "Claude Cowork Agent", "Claude"],
  splash: "claude-code-ascii-banner.txt",
};
```

**The first two options.** Both names have to go. Anthropic's branding guidelines for Managed Agents disallow "Claude Code Agent" and "Claude Cowork Agent", and the shorter "Claude Code" and "Claude Cowork" are ruled out as well, so trimming the last word does not fix anything.

**The third option.** Plain "Claude" is allowed inside a menu already labeled "Agents". This menu is labeled "Assistant", so that condition is unmet. Either rename the menu to "Agents" or switch the entry to "Claude Agent", the preferred wording for a dropdown.

**The splash file.** The banner is ASCII art carrying Claude Code branding, which partners may not use. The prohibition extends to other visual elements that mimic Claude Code, so a redrawn lookalike would fail review too. Replace it with the partner's own artwork.

The revised configuration:

```javascript
const picker = {
  menuLabel: "Assistant",
  options: ["Claude Agent"],
  splash: "our-product-banner.txt",
};
```

One general rule explains all three changes. A product built on Managed Agents should keep its own branding and should not look like Claude Code, Claude Cowork or any other Anthropic product.